Every month, a telecom operator's usage dashboard downloads the whole history of cloud conversations with Claude and throws away everything outside the month in question. The job grows slower each time it runs.

The Compliance API can apply that window on the server. Its remote session list, available to Claude Enterprise organizations with a Compliance Access Key scoped `read:compliance_user_data`, takes `created_at` range parameters: `gte`, `gt`, `lt` and `lte`, each in RFC 3339 format. Combining a lower and an upper bound selects June 2026:

```bash
curl --fail-with-body -sS -G \
  "https://api.anthropic.com/v1/compliance/apps/sessions/remote" \
  -H "x-api-key: $ANTHROPIC_COMPLIANCE_ACCESS_KEY" \
  -H "anthropic-version: 2026-10-21" \
  --data-urlencode "created_at.gte=2026-06-01T00:00:00Z" \
  --data-urlencode "created_at.lt=2026-07-01T00:00:00Z" \
  --data-urlencode "limit=100"
```

Leaving off the `created_at.lt` line returns every session created since June 1. The bounds apply to when a session was created, not to its latest activity.